**Annotated reading list for developers building legal tools on Claude**

Three resources cover different needs. Each entry below starts from the problem a developer is facing.

**"My document search is not good enough."**
Retrieval-augmented generation (RAG) is the customary way to search a collection with an LLM. Its basic form might be insufficient under two conditions: the documents are large, or precise retrieval is crucial. Either one is a reason to consider summary indexed documents, an advanced RAG approach. The Claude Cookbook summarization recipe explains it in a dedicated part with example code: https://platform.claude.com/cookbook/capabilities-summarization-guide

**"I want to see contract summarization built in full."**
That same recipe serves here too, since it contains a fully implemented, code-based example of Claude summarizing contracts.

**"Readers need information that is accurate and explainable."**
Turn to the Citations recipe in the Claude Cookbook, which gives guidance on both qualities: https://platform.claude.com/cookbook/misc-using-citations

**"The summaries do not meet the standards of my practice area."**
This calls for a different technique. Summary indexed documents helps with exploring a large collection and retrieving from it. Fine-tuning, which trains Claude on a custom dataset, improves its ability to generate summaries for a specific use case. Fine-tuning is only available through Amazon Bedrock at present. For more detail, read the AWS launch blog post, whose subject is fine-tuning Claude 3 Haiku in Amazon Bedrock: https://aws.amazon.com/blogs/machine-learning/fine-tune-anthropics-claude-3-haiku-in-amazon-bedrock-to-boost-model-accuracy-and-quality/